Seven numbered parts make up the report that a user receives after asking Anthropic's marketing plugin for competitor research. Numbers 1 and 2 are the executive summary and the competitor profiles. From there the document compares messaging in a matrix (3), analyzes content gaps (4), lists opportunities (5) and threats (6), and closes with recommended actions (7). This order is set by the competitive-brief skill, invoked as `/competitive-brief`, in the knowledge-work-plugins GitHub repository.